An internal directory page at a large translation agency is supposed to show everyone in the company's Claude organization. The developer's script calls the organization-management endpoints, yet the page shows fewer people than expected, and she suspects the results arrive in several batches.

The place to settle this is the Claude Platform Admin API reference, at `https://platform.claude.com/docs/en/api/admin.md`. The Admin API handles organization management, and its reference gives the endpoint parameters, the responses and the pagination. Pagination means that a long list is returned one portion at a time, so she should read how it works there and compare it with what her script does.

The reference is also where to confirm a parameter name or the shape of a response. For authentication and SDK or CLI usage, the separate Admin API guide is at `https://platform.claude.com/docs/en/manage-claude/admin-api.md`.